A data analyst has inherited a folder of monitoring queries from someone who left the company. He can't read them well, and he also needs to write a few new ones. He checks whether the Dynatrace MCP Server plugin in the Claude marketplace has anything for working with DQL, the query language through which it accesses Dynatrace data.

It lists four DQL tools. Two translate between everyday language and queries: `explain_dql_in_natural_language` matches his inherited folder, and `generate_dql_from_natural_language` matches the new queries. The other two, `verify_dql` and `execute_dql`, are named for checking a query and for running one.

Before relying on them, he should note that the package is deprecated and no longer maintained. Its listing sends local development users to Dynatrace-for-AI + dtctl and agent-to-agent users to the Dynatrace Remote MCP Server.